Seeing "Update the app to sign in to this account" in Claude Mobile, or being unable to sign in there when the account requires texted sign-in codes, calls for updating the app and retrying. On Android the required release is Claude for Android 1.261030 or later; on iOS it is Claude for iOS 1.261023 or later. These minimums apply to accounts with Claude's two-step verification by text message turned on.